The `@claude review` command starts a review from Claude Code's Code Review feature only when it is posted in the right place. It doesn't work in an inline comment, in a review body, or when added through an edit. If you put it in one of those, post it again at the start of a new top-level comment on the pull request. Other conditions for comment commands also apply, including write access to the repository.